**The tool-calling loop in Python, one iteration at a time**

Tool use, also known as function calling, lets Claude ask an application to run a function and then work with the result. The Anthropic Python SDK supplies two helpers for it. The `@beta_tool` decorator, imported from `anthropic`, turns a pure Python function into a tool and generates the tool schema from its signature and docstring. The tool runner, `client.beta.messages.tool_runner`, lives in the client's `beta` namespace and handles the calls automatically.

```python
import json
from anthropic import Anthropic, beta_tool

client = Anthropic()


@beta_tool
def get_weather(location: str) -> str:
    """Get the weather for a given location.

    Args:
        location: The city and state, for example, San Francisco, CA
    Returns:
        A JSON-encoded string with the location, temperature, and weather condition.
    """
    return json.dumps(
        {"location": location, "temperature": "68°F", "condition": "Sunny"}
    )


runner = client.beta.messages.tool_runner(
    max_tokens=1024,
    model="claude-opus-5-6",
    tools=[get_weather],
    messages=[{"role": "user", "content": "What is the weather in SF?"}],
)
for message in runner:
    print(message)
```

No schema is written by hand in this program. The annotated parameter `location: str` and the docstring are the material that the decorator works from, and the decorated function itself goes into the `tools` list.

The `for` loop is where requests happen. Every pass sends one API request. Suppose that the first response contains a call to `get_weather`. The runner executes the function, and the JSON string that it returns travels to the model in the second pass. The loop body only prints each message, because the application code neither dispatches the call nor sends the result back.

Custom functions are one kind of tool among others. The Python SDK can also run the browser use tool and the computer use tool, and for those two the route is the SDK toolsets.